**Q: I've shipped Mac apps before, so I figure an Xcode project with the Zoom Video SDK frameworks added is all I need to get going. Is that right?**

No, that covers one prerequisite out of three. The macOS Video SDK skill in the Zoom plugin for Claude (in the `anthropics/knowledge-work-plugins` repository) does list an Xcode macOS app set up with the SDK frameworks, but it adds two more. You need a token backend service, which in the skill's implementation path issues the short-lived Video SDK token before the app joins a session. You also need audio, video and screen permissions, along with entitlement checks.